**I exported my unidentified addresses, uploaded a sheet to import as TRES contacts, and now I wonder if I picked the wrong copy. Would Claude tell me?**

It is instructed to. When every row has a blank Contact Name, the tres-import-contacts skill in the TRES Finance plugin for Claude Code tells you so, and it regards the likely cause as uploading the unfilled template by mistake. Rows without a name are skipped, so such a file has nothing to import. The skill also speaks up when a file is empty in the other sense, with headers present but no data rows underneath. If it was the unfilled template, upload the copy in which you filled in the names.